When setup of Claude Code's PR Steward for GitHub pull requests runs into a problem, the message about it shows in your Claude organization's admin settings. Examples are "The GitHub connector is not enabled for your organization." and "PR Steward is on but not watching any repositories yet." The page that displays these setup messages is **Claude Ship**, and its address is https://claude.ai/admin-settings/claude-ship.